**Interleaved thinking and ZDR: eligible or not?**

Eligible, with one caveat. ZDR stands for zero data retention, and interleaved thinking on Claude Platform falls within its eligibility. Interleaved thinking is the reasoning Claude can do after a tool returns and before it makes another call or answers, and it is part of adaptive thinking.

The caveat is that restrictions apply to Covered Models. The feature's eligibility therefore doesn't settle the question for every model that supports it. Check whether the model you plan to use is a Covered Model, and what those restrictions are, before treating your setup as ZDR eligible.